**Why a Claude Code tab title has no leading glyph in some terminals**

A Claude Code tab title that begins without the status glyph seen in other terminals can be intended behavior. Some terminals display a session's state on their own, indicating that it is working, waiting on the user, or done, so Claude Code omits its own marker from the front of the title. This happens when the terminal reports that it supports the OSC 7501 Program Status Protocol. The terminal's documentation explains where it shows the status.